**How many tools come with the Checkout.com plugin in the Claude marketplace, and is there a pattern to their names?**

The listing shows 12 tools, and their names fall into two groups by prefix. Eight begin with `developer-documentation___`, for example `developer-documentation___guide` and `developer-documentation___api_search`. The other four begin with `payment-actions___`, for example `payment-actions___get_payment_details` and `payment-actions___list_entities`. In both groups, three underscores separate the prefix from the rest of the tool's name. All 12 belong to the Checkout.com MCP, the listing's name for what the plugin supplies for onboarding and investigating payments.